A junior employment attorney is juggling three new absences at different stages of paperwork and needs to know which date comes up first for each.

The log-leave skill, in the employment-legal plugin from Anthropic's claude-for-legal repository, has Claude compute the first upcoming deadline from the information given at intake. It applies three rules:

- If the designation notice has not yet been sent, the deadline is 5 business days from the leave start.
- If medical certification was requested but not received, the deadline is 15 days from the request date.
- If both were sent and received, the next deadline is at 75% exhaustion.

For her first case, with no designation sent, the count begins at the leave start date. For the second, still awaiting certification, it begins at the request date. The third has both steps complete, so 75% exhaustion comes next. The plugin's outputs are drafts for attorney review.